Elena builds a Claude Code mod that traces interface activity across all the mods her design team uses. Her catch-all handler sees everyone's controls, but when she narrows it with a filter on Claude Code v2.1.323, other mods' events vanish.

The difference is the matcher, the filter object passed as the second argument to `on`. A hook (event handler) on a wildcard event name with no matcher runs for every mod:

```javascript
on('*', hook)
on('ui.*', hook)
```

Once a wildcard has a matcher, that matcher needs `plugin` in order to cover other mods. Elena can name one mod without its marketplace, as in `{ plugin: 'other-mod' }`, or use `{ plugin: '*' }` for all of them. The `{ plugin: '*' }` form needs Claude Code v2.1.323 or later, and before that version a hook with no `plugin` ran for every mod.